A sales engineer reports a loop: the browser says the login worked, she switches back to Claude Desktop, and the app asks her to sign in again right away. The help desk has already had her repeat it three times.

Her company deploys Claude Desktop with a bootstrap server, the HTTPS endpoint that returns her configuration after sign-in. An immediate re-prompt usually means that server answered `401` or `403`, so the status code tells the administrator where to look.

With a `401`, the administrator checks the `aud` match. The scope that the app requests has to produce a token with an audience the server validates. With a `403`, authentication succeeded, but she is missing from the group or role entitled to receive configuration, so her membership is the thing to correct.